Some Claude Managed Agents responses carry the agent's `system` prompt with its newlines left literal, and the launch-your-agent skill for Claude Code parses them with Python's `json.JSONDecoder(strict=False)`, run through `python3`, in place of jq:

```bash
python3 -c "import json,sys; d=json.JSONDecoder(strict=False).decode(open('/tmp/resp.json').read()); print(d['id'])"
```

jq rejects these payloads. The symptom named in the skill's troubleshooting list is jq's message "control characters … not allowed".